**Q: I hit my limits in Claude Code fairly often. Once I claim the $100 API credit on Max, will those limits go up?**

They'll stay the same. The monthly API credits for Max, Ultra, and Team plans are separate from your plan limits, and they don't change your usage limits in Claude, Claude Code, or Claude Cowork. They don't pay for extra usage in those products either. The credits form a balance in your linked Claude Console organization, and that balance is for building your own apps and agents on the Claude Platform.